**What exactly is in `user_message_uuids` (plural) in the TypeScript Agent SDK, and where do I find it?**

It lists the `uuid` of every message you sent that Claude Code answered in the turn, and it requires Agent SDK v0.3.259 or later. The list covers messages merged into one turn. Regular messages (those without `isSynthetic: true`) that Claude Code picks up while the turn is running are added to the result's list.

Claude Code sets it on the result and on each reply frame that carries the singular `user_message_uuid`. The list always contains that singular value and holds at most 64 entries. To check for a particular message, look for its ID anywhere in the list:

```typescript
const answered = result.user_message_uuids?.includes(sentUuid);
```

`sentUuid` is the `uuid` you set on the message.